Repositories hosted outside github.com gained two kinds of support in Claude Code 2.1.119. Shorthand links in output of the form `owner/repo#N`, which had always gone to github.com, began following the git remote's host. And a URL for a GitLab merge request, a Bitbucket pull request, or a GitHub Enterprise PR became valid input to the `--from-pr` flag.